A student reading through Claude Code plugins for a course project is puzzled. One plugin sends the same task back round after round, and he cannot tell how it knows whether it is running or when it should finish.

That plugin is ralph-loop, and the plugin-settings skill in the plugin-dev toolkit (anthropics/claude-plugins-official) describes how its hook script, `stop-hook.sh`, uses the state file `.claude/ralph-loop.local.md`. According to the skill, the hook first checks whether that file exists. If it doesn't, the loop is not active and the hook exits quickly.

When the file is there, the hook reads the iteration count and `max_iterations` from the frontmatter, the YAML block at the top of the file. It extracts `completion_promise`, which is used for loop termination. It reads the markdown body as the prompt to feed back, and it updates the iteration count on each loop.